The header named `traceparent` carries OpenTelemetry trace context on a Claude API request. It matters when the request bypasses the Anthropic SDK, either as raw HTTP or through a different client, because that header is what links the request to your own trace. Python code adds it with the trace context propagator, which reads the span that is active at that moment and writes the header into the dict it receives.

```python
from opentelemetry.trace.propagation.tracecontext import TraceContextTextMapPropagator

# headers is the dict of request headers
TraceContextTextMapPropagator().inject(headers)  # adds traceparent for the active span
```